**A broken lookup that never crashed the bot**

Elena is on call for a cinema's showtime assistant. The schedule database went down overnight, yet the bot kept running, and nobody was paged because no exception reached the application.

The bot uses the Claude Python SDK's tool runner, `client.beta.messages.tool_runner()`, which loops between Claude and the team's functions. When one of those functions raises, the loop continues, passing the error text to Claude as the tool result.

The failure is visible in OpenTelemetry tracing, which is in beta, so span names and attributes can change between versions. The span for the function, such as `anthropic.custom_tool_use get_showtimes`, gets status ERROR with `error.type=tool_error`. A span is one timed step in a trace, with a status and key-value attributes. Elena builds her alert on `anthropic.custom_tool_use` spans with that status and error type, and the tool name in the span name tells her which function failed.